Claude's PDF support is stable on several platforms, but the accepted source types differ. A source is the way the PDF reaches Claude: a URL, base64-encoded data, or a Files API `file_id`. The Claude API, Claude Platform on AWS, and Claude Models on Google Cloud (Anthropic managed) have no noted restriction on sources. Amazon Bedrock, Amazon Bedrock (bedrock-runtime), and Claude Models on Google Cloud (Google managed) take base64 sources only.